The Laravel Boost plugin from the Claude marketplace runs as an MCP server, and a single Artisan command is how it runs:

```
php artisan boost:mcp
```

Running this way gives Claude direct access to the structure and capabilities of the Laravel application. Laravel Boost is a development toolkit for Laravel, and this MCP server is the means by which Claude reaches the project it is helping with.